A history-quiz generator for secondary schools asks for questions about wars and revolutions. With an older model, the developer began each reply with "Sure, question one:" so that a harmless request wouldn't be turned down. He is now switching to Claude Opus 5.6 and asks what should replace that nudge.

No special mechanism is needed. The nudge is a prefill, which Claude 4.6 and later models and Claude Mythos Preview reject with a 400 error on the last assistant turn. Current models such as Claude Opus 5.6 are much better at refusing appropriately, so clear prompting in the `user` message, with no prefill, should be sufficient:

```text
Write ten multiple-choice questions on the causes of the French Revolution for a secondary school history class.
```

He deletes the partial assistant message from the Claude API request and states the task plainly.